360 is the ceiling for `timeout-minutes` when giving a timed-out security scan job more time, and Bedrock users must extend `role-duration-seconds` and the role's maximum session duration along with it. Other listed remedies adjust the scan itself: a higher `scan_agents` allows more agents at once, a lower `scan_effort` or `change_scan_effort` reduces the effort setting, and `suggest_patches: false` drops suggested fixes. Those four inputs belong to the Claude Security GitHub Action.